**Halfway through a session we detect a slow user and flip the cache lifetime to 1 hour. Free upgrade?**

No, it costs one full rewrite. Anthropic tested this on October 21, 2026, on the Messages API with Claude Fable 5.1, Claude Opus 5.5, Claude Sonnet 5.5 and Claude Haiku 5.5. In conversations already in the prompt cache at the 5-minute duration, the first 1-hour request that added a turn read nothing and wrote the whole prompt at the 1-hour price, 55 times out of 55. The following 1-hour request read everything, 36 of 36.

Sending a 1-hour request with nothing added doesn't avoid the rewrite. Such requests read the 5-minute entries but did not extend them, and the same request read nothing 8 minutes later.